**Is there a setting in Claude Desktop on 3P where I pick "Restricted" and everything gets configured?**

No such switch exists. In Claude Desktop on third-party (3P), a security profile is a set of configuration keys that an administrator can start from. The three recommended profiles, Standard, Restricted and Locked down, are worked examples. They are not presets built into the app. You take the keys and values from the profile closest to your needs and adjust them for your environment, for instance by replacing placeholders such as `<your-collector>` with your own value. You also add the inference-provider keys for your cloud to whichever profile you choose.